Measuring an email sequence happens at two levels. Each email is tracked by open rate, click-through rate and unsubscribe rate, while the sequence as a whole is tracked by overall conversion rate, time to conversion and drop-off points. A primary conversion metric is named as well, along with a suggested review schedule such as weekly in the first month and monthly afterward. This tracking list is what the email-sequence skill of Anthropic's Marketing plugin has Claude include.